**I've run the Claude for Manufacturing morning pulse for a while, and I assumed only open stops and open repair orders in the newest export could mark a machine as down. Is that the whole rule?**

That is only part of it. The morning-plant-pulse compute engine, `pulse_compute.py`, also puts a machine on its `down` line (the line naming down machines that are not already on the lockout list) for a stop of an hour or more, an older stop with no end, or an open diagnosis in the last 7 days. These records count while the machine has made nothing since and other machines have produced output. If the machine has no output rows, the engine narrows the check and counts only last night's records.